**How to replace an Enterprise Frontier Safeguards bucket or key on Google Cloud**

Enterprise Frontier Safeguards (EFS) is a beta feature, labeled Preview by Google Cloud. A platform (a company that serves Claude to its own end customers) using Claude Models on Google Cloud (Google managed) stores retained prompts and responses in a Cloud Storage bucket in its own project. Swapping out that bucket follows a fixed order.

1. **Clear the Safety Cases.** A Safety Case is what appears in the bucket when automated review finds possible misuse. Respond to every open case in the bucket you are replacing, then wait for those cases to close.
2. **Define the new bucket in Terraform.** In `main.tf`, add a second module block and a second output, both under new names, and run the Terraform commands again.
3. **Set up notifications** for the new bucket.
4. **Save it.** Sign in as an admin and save the new bucket.

Replacing the encryption key is shorter: create another key, then save it in the same manner.

The old resource is not finished once the new one is saved. Anthropic still needs the previous bucket or key for data that was stored earlier, so leave it working until it expires.

A matching obligation covers end customers who hold their own key and bucket. Their settings live on their user profile and are changed through the data controls API, also in beta. When you use that API to replace, remove, or turn off a key or bucket, whoever holds the resource has to keep it functioning in Google Cloud, again because already-stored data depends on it.